**Running on Kubernetes doesn't always mean a Kubernetes login to Vault**

A self-hosted Claude Managed Agents server can sit in a cluster and still be unable to authenticate to HashiCorp Vault as a pod. The deciding factor is whether the server pod carries a service account token. The server Helm chart doesn't provide one, so chart installs use `approle`. An install that you built yourself, with a token in the server pod, can use the `kubernetes` method. Its Vault role must trust the server's own namespace and service account, and the sandboxes' namespace, `cma`, is the wrong target.